**Q: Published benchmarks already rank the models. Why would I need my own eval?**

No published model comparison has seen your prompt. That is the starting point of the Claude Academy course "Introduction to Evals", and it is the reason the course gives for running your own test. The course defines an eval as a test on your own cases that gives you a number to decide from. Both halves of that definition matter: the cases are yours, not someone else's, and the result is a number you can use when making a decision. A public ranking was produced without your prompt, so the course has you build an eval on your own inputs and decide from its result.